**Q: I'm nervous about turning off Anthropic's emails for our Claude Enterprise members. Could someone get locked out because a sign-in link never arrives, or miss a security notice?**

That won't happen because of this switch. When "Email updates from Anthropic" is off, members of the Enterprise organization still receive transactional notices. Those include account, security, billing, and legal emails, along with sign-in links.

What the setting is designed to stop is the set of emails that help members get more from Claude, including new features, tips, and occasional offers. An Owner or Primary Owner can turn those off without cutting members off from the messages about their accounts.